**Ruling out a stale thread in Claude Tag**

An admin has verified that a Slack channel is granted a GitHub repository, yet Claude Tag still says it can't find it. The thread where the request was made may be stale. Before looking at any other setting, have someone start over and ask Claude to read a file from the repository, which succeeds when the grant is in place. The place to run that test is a new thread, because new threads in Claude Tag pick up every configuration change.